Why does the agent get only an hour? A product manager files an issue describing a whole web application, and the long-horizon coding agent demo runs out of time with the work unfinished.

The answer in `LEARNINGS.md`, from the archived `anthropics/riv2025-long-horizon-coding-agent-demo` repository, is a Makefile setting. The default `SESSION_DURATION_HOURS ?= 1.0` gave the agent only 1 hour, while the file says a typical full-stack build takes 2–6 hours. The Python code already defaults to `7.0` if the environment variable is absent, but the Makefile was overriding it with the lower value.

The fix is to change the Makefile line so it matches the Python default:

```makefile
SESSION_DURATION_HOURS ?= 7.0
```